**An email body that stops at a quotation mark**

A `send_email` tool receives a message that ends just where a quoted phrase should have begun, and nothing was thrown. Silent truncation like this is how malformed tool input typically shows itself under the Claude API's `eager_input_streaming`, the per-tool setting that streams parameters unbuffered and unvalidated. Both the Python SDK and the TypeScript SDK use a forgiving parser for the accumulated `partial_json`: it ends a string at an unescaped inner quote and drops trailing garbage. Exceptions are raised only for JSON that cannot be parsed at all.